A `user.message` that asks the agent to end one script is the way to stop only part of the primary thread's work in a Claude Managed Agents session with async tools (beta). The agent can list the thread's open scripts and end one of them, and the server then closes that script's open calls. The agent might not do what the message asks. If a script must end, send `user.interrupt`, which ends every open script of the threads that it reaches.